# Code review: summarizing a Claude Compliance API settings response in Python

The function below takes `body`, the parsed JSON from `GET /v1/compliance/organizations/{organization_id}/settings`, which returns an organization's enforced settings.

```python
def summarize(body):
    names = {s.get("name") for s in body["settings"]}
    lines = []
    if "smart_reports_attribution_enabled" not in names:
        lines.append("smart reports attribution: off")
    if "compliance_api_logging_enabled" not in names:
        lines.append("compliance logging: off")
    lines.append(f"usable keys: {len(body['api_keys'])}")
    for key in body["api_keys"]:
        lines.append(key["created_by_id"].lower())
    return lines
```

**Keep: matching on `name`.** The response (`type` `"effective_organization_settings"`) carries `organization_id`, `api_keys` and `settings`. Admin-setting labels can change and can differ between organizations, so `name` is the right handle. Remember that `settings` mixes Boolean, Integer, String and other typed entries.

**Fix: smart reports.** The API can omit `smart_reports_attribution_enabled` when the key was not created in the requested organization. Absence is not evidence that it is off, so print "not reported".

**Fix: compliance logging.** When present, `compliance_api_logging_enabled` tells whether compliance logging is on for this organization. It is omitted on plans without the Compliance API, so this message should also read "not reported".

**Fix: the key count.** Deactivated keys stay in `api_keys` for audit visibility although they cannot authenticate requests. Count the entries where `is_active` is true, and call them active. A key also stops authenticating at `expires_at`, which is null for a key that does not expire.

**Fix: the crash.** `created_by_id` is null when automation created the key or the creator's account no longer exists.

```python
active = [k for k in body["api_keys"] if k["is_active"]]
lines.append(f"active keys: {len(active)}")
for key in body["api_keys"]:
    lines.append(key["created_by_id"] or "no creator ID")
```